The channel's own session in Claude Tag (Claude's second-generation Slack app) exists in a channel where Claude works at the top level, outside threads. A session is the unit of work behind one conversation, and each thread already binds to its own. Such a channel carries one more, belonging to the channel itself and kept separate from every thread's session.